**`deployment_run.*` webhook event types (Claude API beta)**

`deployment_run.started`, `deployment_run.succeeded` and `deployment_run.failed` are the deployment run events of the Claude API beta webhooks. Their data objects carry `deployment_run_id`, the ID of the deployment run that triggered the event. Unlike the `deployment.*` events, they define no `deployment_id` field.

```json
{
  "type": "deployment_run.failed",
  "deployment_run_id": "<deployment run id>",
  "organization_id": "<organization id>",
  "workspace_id": "<workspace id>",
  "id": "<deprecated resource id>"
}
```